**macOS Keychain storage for Claude Code credentials**

The encrypted macOS Keychain is where Claude Code keeps credentials on a Mac. The Keychain can reject a write, for example when it's locked during an SSH session. In that case Claude Code saves the login to `~/.claude/.credentials.json` with file mode `0600`, the same storage it uses on Linux. One kind of login gets no such fallback: a Claude Console login that creates an API key fails until the Keychain becomes writable.